A new office manager at an architecture studio has inherited the queue of staff requests. One colleague says a shared drive has disappeared. The manager wants to see whether others reported the same thing, find any written guidance, confirm who the colleague is, and start whatever standard procedure exists, all without jumping between applications.

The studio handles requests in Risotto, so the Risotto plugin in the Claude marketplace matches this job. According to its listing, the plugin lets users browse tickets, search their knowledge base, look up users, and run runbooks and automation tools "directly from your AI workflow." Each of the manager's four steps lines up with one of those abilities: tickets for similar reports, the knowledge base for guidance, user lookup for the colleague, and runbooks or automation tools for the procedure. The plugin is added from claude.com/marketplace/plugins/risotto through "Add to Claude."